**Show me an actual edit the audit makes**

*Nervous about refunds going out unchecked. Does `/claude-api prompt-audit` in Claude Code just delete verification steps?*

In Anthropic's support-desk example for Claude Opus 5, it narrowed the step instead of deleting it. The proposed hunk:

```diff
-After any refund or escalation, verify twice before submitting: re-fetch
-the order, re-check every figure in your reply against the fresh lookup,
-and review the reply a second time for errors.
+Before submitting a refund or an escalation, re-fetch the order and confirm
+every figure in your reply matches the fresh lookup.
```

One check survives: re-fetch the order and confirm the figures match. The second review of the reply is gone. The command also listed what it left unchanged on purpose, namely the refund window, the tone requirement and the quality bar.